**What comes back for a personal plugin that its author never shared? An error?**

You get an empty list. In the Claude Enterprise Plugins API, a member-owned plugin with no shares returns no items from `GET /v1/organizations/plugins/{plugin_id}/shares`, whereas an organization-owned plugin returns `404`. One caution applies: an empty page is the complete list only when its `next_page` is `null`.

The Anthropic Python SDK fetches further pages for you while you iterate, so counting inside the loop gives a reliable answer. The key needs the `read:plugins` scope.

```python
client = anthropic.Anthropic()

count = 0
for share in client.organization.plugins.shares.list("plugin_01Mr2wP7sU3aJ8vX5cY6nS9t"):
    count += 1

print(f"shares: {count}")
```